**Decision guide: does the Zoho People connector fit the task?**

Three questions help a team judge the Zoho People MCP connector, which the Claude Marketplace lists under the name Zoho People and also calls the Zoho People MCP Server.

**1. Is the aim to work with HR data by asking an assistant?** The connector is built for that case. Its listing says that it lets AI assistants access and manage employee and HR (human resources) data using natural language, so a person working with Claude would phrase requests in ordinary words.

**2. Does the task involve adding or changing records?** If so, permissions decide the matter. The listing states: "With the required permissions, it can create, update, and manage employee and HR records." A team that wants an assistant to create a record, or to update one that already exists, needs those permissions in place. The listing does not spell out which permissions they are.

**3. Which tools come with it?** Tools are the named operations that a connector exposes to an assistant, and this connector has four. They are `ZohoMCP_listTools`, `ZohoMCP_getSchema`, `ZohoMCP_getFeatures` and `ZohoMCP_executeTool`. The listing gives these names without explaining their individual behavior, so a team that needs to know exactly what each tool does will not find that detail on the listing page.